# Claude's Built-in Web Search Tool

Some questions depend on information that is recent or specialized, such as the latest developments in quantum computing. For these cases Claude includes a built-in web search tool, which lets it search the internet and use what it finds to answer the user. A server might send Claude a question about new quantum computing work, and Claude might search the web and write its answer from three results.

Web search differs from most tools in who does the work. With other tools, the developer has to write the implementation, meaning the code that carries out the action. With web search there is nothing to implement, because Claude handles the whole search process automatically. The developer's only job is to supply a short schema, a small object that switches the tool on.

The Claude Academy course "Claude with Google Cloud's Vertex AI" writes that schema in Python with three required fields, `type`, `name` and `max_uses`:

```python
web_search_schema = {
    "type": "web_search_20250305",
    "name": "web_search",
    "max_uses": 5
}
```

Once this object is in the tools list of a request, the decision about searching belongs to Claude. With the `web_search_20250305` tool enabled, Claude reads the question and determines automatically whether a search is called for. A user who asks "What's the best exercise for gaining leg muscle?" might trigger a search for current fitness research. The schema makes searching available, and the content of the question determines when Claude uses it.